**The `mcpServers` field in a Claude Code plugin manifest**

`mcpServers` is the field of a Claude Code plugin's `plugin.json` that gives the location of MCP server configuration or defines it inline. The value is either a string path to a JSON file or a configuration object, and the default is `./.mcp.json`.

```json
{
  "mcpServers": "./.mcp.json"
}
```

For simple plugins, the plugin-dev manifest reference recommends a single inline server (under 20 lines). Complex plugins should use an external `.mcp.json` file, and plugins with multiple servers should always use an external file.